When a system prompt written as an array literal refuses to convert in Claude API C# code, the fix is to construct a `List<TextBlockParam>` explicitly. Searching for a dedicated `SystemTextBlockParam` class leads nowhere, because the SDK uses plain `TextBlockParam` for system text. A single `string` is also accepted. Both forms convert to the union `MessageCreateParamsSystem?`, the declared type of `System`.

```csharp
// string form
System = "Reply in French.",

// block form
System = new List<TextBlockParam> { new() { Text = "Reply in French." } },
```